**Typography and bullets in the pitch-deck skill**

The Pitch Agent plugin in Anthropic's financial-services GitHub repository includes a skill named pitch-deck, which instructs Claude on filling investment banking PowerPoint templates with data. It treats a slide as a hierarchy of eight text levels and gives each a typical size range. These ranges are meant to be adjusted to the template's own specifications.

At the top, a slide title runs 40-48pt in bold. A subtitle, such as a market definition or slide descriptor, is 18-22pt and also bold. Section headers like "Key Projections" or "Commentary" drop to 14-16pt regular, and block labels like "Segments Included" sit at 12-14pt regular.

Below them comes the content. Bullet points and body text, called block content, are 11-14pt regular. Inside a table, column headers are 10-12pt bold and cells are 9-11pt regular. Footnotes carrying sources and notes are the smallest text, 8-9pt in italic.

Consistency within a level is stricter than the ranges. Boxes at the same hierarchy level must use identical font sizes: "Segments Included" matches "Segments Excluded", "Definition" matches "Scope Rationale", and left-column bullets match right-column bullets. All block labels match one another, as do all section headers.

Bullet symbols depend on context. The ✓ marks included or positive items, meaning things within scope or features present, and × marks excluded or negative ones, meaning things outside scope or features absent. Neutral lists and commentary take •, process steps and rankings take 1. 2. 3., and secondary points under a main bullet take –. Within one section, bullets must agree in symbol, size and indent.